Leila, a platform engineer, is diagramming how a message moves from scheduled to sent. Whether failed messages get retried is still an open question for her team, and her first attempt to pack the page was rejected over a state with no way out.

Both points concern `doc-machine`, the lifecycle block of the html-plan plugin. The `+` and `-` marks work on arrows only. `+` is for an arrow that hangs on a decision, as the retry does:

```
+ failed  -retry->  sending   : retry ×3
```

If the whole machine is new, nothing is marked. The pack step, which builds the single file, refuses states that cannot be reached and dead ends that are not `final`. An ending state must therefore be declared like `state cancelled final`. A machine should be kept to 8 states.